**Revision 1 in a tunnel's Helm history**

Revision 1, when it is failed and the only entry in the Helm history of a Claude Enterprise MCP tunnel, indicates that the first install failed. Check, then uninstall:

```bash
helm history mcp-tunnel -n mcp-tunnel
helm uninstall mcp-tunnel -n mcp-tunnel
```

Uninstalling keeps the `mcp-tunnel` Secret, and you install the chart again afterward. All other situations leave the release installed: a failed upgrade gets the same `helm upgrade` once more, and anything else is handled by applying the change. Substitute your install name if it differs.